**Q: Writing a monthly P&L summary. Is "top sellers drove growth" good enough?**

Not according to the profit-and-loss (P&L) narrative example in the month-end-prep skill of Anthropic's Small Business plugin. That example credits its sample narrative with naming a specific product rather than just saying "top sellers." The sample, written for a small candle maker called Cascade Candle Co., attributes March 2024 revenue of USD 18,400 almost entirely to the Spring Collection launch on March 8. It then names the item: "The Lavender + Sage three-pack was your top seller, accounting for roughly a third of units."